Before load-testing a conference Q&A bot, a developer wants to know whether linking a Claude subscription lifts the Claude API limits on her Claude Console organization. She can link either her Claude Ultra plan ($200 USD in monthly credits) or her company's Claude Team plan, which pools $260 USD.

An organization linked to an eligible Max, Ultra, or Team plan moves up to at least the Start usage tier. When its monthly credits are over $200 USD, it moves up to at least the Build tier. Ultra's $200 USD isn't over that line, so it guarantees Start; the $260 USD pool guarantees Build. Claiming credits changes the tier in no other way, and the credits don't count toward moving higher. An organization receives credits from one plan only, and changing the link later requires contacting support.